**RBAC Groups API: availability**

The RBAC Groups API is the part of the Claude API that works with an organization's RBAC Groups, and it is available to Claude Enterprise organizations only. The restriction covers the API as a whole, so it applies to individual endpoints such as Delete RBAC Group (`DELETE /v1/organizations/rbac_groups/{rbac_group_id}`). An organization that is not a Claude Enterprise organization cannot use it.